**Q: My MCP server names a model in `modelPreferences` on its sampling request, so that's the model that will run, correct? I assumed it worked like picking a model in an API call.**

No. In a Model Context Protocol `sampling/createMessage` request, where a server asks the client to sample an LLM, the client has full discretion over which model to select. The optional `modelPreferences` parameter only states what the server would like, and the client MAY ignore it.

```json
"modelPreferences": {
  "hints": [{ "name": "claude-3-sonnet" }],
  "intelligencePriority": 0.8,
  "speedPriority": 0.5
}
```

With these preferences, a client remains free to choose a model other than `claude-3-sonnet`, so write your server without assuming a particular one. Sampling itself is deprecated as of protocol version 2026-07-28 (SEP-2577) and remains specified for at least twelve months.